Adding Claude API access to a project begins at the language's package source. On PyPI the step is `pip install anthropic` for Python, and on RubyGems it is `bundle add anthropic` for Ruby. TypeScript uses npm with `npm install @anthropic-ai/sdk`, and C# uses NuGet with `dotnet add package Anthropic`. PHP pulls two packages through `composer require "anthropic-ai/sdk" "guzzlehttp/guzzle:^7"`, with the SDK listed on Packagist. Go runs `go get github.com/anthropics/anthropic-sdk-go/v2`. Java declares `implementation("com.anthropic:anthropic-java:3.27.0")` from Maven Central. Each step installs the Anthropic SDK for that language.